`/setup-bedrock` opens an interactive wizard in Claude Code for configuring Amazon Bedrock: authentication, region, and model pins. The command stays hidden from the `/` command menu until the variable `CLAUDE_CODE_USE_BEDROCK=1` is set, so before then you have to type its full name. People using Amazon Bedrock for the first time can reach the same wizard from the login screen.

```text
/setup-bedrock
```